A developer building a grocery-delivery chatbot in Go logs the JSON that goes to the Claude API and notices that some fields she never filled in appear as `0`, while others vanish. She wants a rule that predicts which is which.

The rule is in the struct tags. For request fields, the Anthropic Go SDK follows the `omitzero` semantics of the Go 1.24+ `encoding/json` release, under which a field tagged `omitzero` can be left out when it holds its zero value. Required primitives, such as `int64` or `string`, and required `time.Time` fields are tagged `api:"required"` and carry no `omitzero`. Their zero value is therefore sent in the body or query.

```go
// Illustrative type: X is a required field
Point: anthropic.Point{
	X: 0, // required field will serialize as 0
},
```

The zeros that she never set come from required primitive fields. Reading a field's tag tells her in advance whether its zero value will reach the API.